A claims analytics lead wants to know which automated check a given state manual is meant to support. The fraud-detection skill in Anthropic's healthcare plugin (repository anthropics/healthcare) runs 22 deterministic detectors over claims, and its state Medicaid policy crawl records this link for each document it collects. According to `state-policy/CRAWL.md`, every entry in a `<state>.json` config's `docs:[{title, detector, url, pp}]` list carries a `detector` field. Claude tags that field with the D-id, or several D-ids, of the detectors the document would inform. The IDs named for tagging are D4, D15, D16, D19, D20, D23 and D3. Reading the field tells the lead which detectors each manual serves.